Military and Veteran Family Assistant is a connector listed in the Claude marketplace, where it is described as "An assistant to help military and veteran families find and access resources." The connector supplies Claude with a list of programs intended for these families, and that list has been reviewed. Its marketplace listing carries an "Add to Claude" link.